**Worked example: choosing 400 days for `ReviewExpiryDays`**

A team runs customer-owned storage on Amazon S3 for Enterprise Frontier Safeguards (EFS), which is in beta. Its bucket has used the default expiry of 2,555 days, and the team is considering 400. The setting is `ReviewExpiryDays` in the CloudFormation template, the only value in the file that customers set themselves. It governs when Safety Case files and the team's responses expire, and 400 is well under the 9,999 maximum.

1. **A new Safety Case file** expires after 400 days. It then stays as an earlier version for another 400 days.
2. **A summary** expires after 28 days, since 28 is sooner than 400. Its earlier version lasts no more than 3 days.
3. **A response that someone deletes or replaces** also stays as an earlier version for 400 days. To remove it at once, the team deletes all of its versions.
4. **A 500-day-old file already in the bucket** falls under the new number as well, so the change can expire it. Earlier versions of existing files can be removed too.
5. **A file still under review** gets no extension. It expires even though the review is incomplete, which is why a team should ask its Anthropic account team before setting a low number.

Had the team used Terraform, the variable would be `review_expiry_days`, and it would need to accompany each apply. Omitting it once would restore 2,555.